A conversation held with Claude in PowerPoint on one device will not show up on another, since the history lives in the local browser's IndexedDB storage and does not sync. It survives a reinstall of the add-in and a switch to a different Claude add-in. To erase it, use Settings, which is possible at any time. Doing so leaves untouched the messages and attachments that Anthropic keeps. These rules describe chat history in Claude for PowerPoint.